An engineering manager has staff across Europe and Asia, and several have asked whether they can speak to Claude Code in their first language instead of typing.

Claude Code voice dictation supports 20 languages: Czech (`cs`), Danish (`da`), Dutch (`nl`), English (`en`), French (`fr`), German (`de`), Greek (`el`), Hindi (`hi`), Indonesian (`id`), Italian (`it`), Japanese (`ja`), Korean (`ko`), Norwegian (`no`), Polish (`pl`), Portuguese (`pt`), Russian (`ru`), Spanish (`es`), Swedish (`sv`), Turkish (`tr`), and Ukrainian (`uk`).

Each person puts the code or the language name in the `language` setting, through `/config` or settings. A Warsaw developer would use:

```json
{
  "language": "pl"
}
```

A language outside the list makes dictation fall back to English. Dictation also requires a Claude.ai account and a local microphone.